**Reporting "still working" needs a defined custom tool**

A video transcoding service lets Claude kick off conversions that take minutes. The developer replies to a call with a "still working" result and sends the output later. After a refactor drops the conversion tool's definition from the request, the Claude Messages API starts rejecting the conversation.

This pattern uses async tools, and it has a condition. A `tool_result` block can set `status: "running"`, or follow an earlier result of the same call, only when the call's tool is a custom tool that the request defines. Otherwise the API returns a 400 `invalid_request_error` before calling Claude, such as:

```text
messages.2.content.0: a `tool_result` can set `status: "running"`, or follow an earlier result of the same call, only when the call's tool is a custom tool that the request defines.
```

The path points to the offending result. Restoring the conversion tool as a custom tool defined in the request satisfies the condition.